**Q: Oops, I just sent a batch to the Claude API with the wrong prompts in it. If I cancel it, everything stops dead right away, doesn't it?**

Not necessarily. In the beta Message Batches API, you can cancel a Message Batch, which is a batch of Message creation requests, at any time before processing ends:

```
POST /v1/messages/batches/{message_batch_id}/cancel
```

Once cancellation is initiated, the batch enters a `canceling` state. During that state, the system may complete any in-progress, non-interruptible requests before it finalizes the cancellation. Some of your requests may therefore still finish after you send the cancel call. The window also has a limit, since cancellation applies only while processing has not yet ended.